**The beta tool runner's `thread` setting**

The beta tool runner in Anthropic's SDKs uses a message thread by default. Message threads are a beta Claude API feature that keeps a conversation on the server so later requests send only new messages. A runner that creates its own thread defaults to `continue_unthreaded`, the setting that carries on without `thread` after a `thread_unsupported_request` error. You can turn threads off when creating the runner. In both examples, `...` stands for your other arguments.

Python:

```python
tool_runner(..., thread=False)
```

TypeScript:

```typescript
toolRunner({ ..., thread: false })
```